Every name that a band-name brainstorming site produced sounded alike, so its creator reached for the randomness controls he knew from other projects. He added `top_k` to his Claude Sonnet 5.5 call and got a 400 error. He swapped it for `top_p`, then for `temperature`, and each attempt failed the same way.

No choice of value fixes this. Claude Sonnet 5.5 (`claude-sonnet-5-5`) returns a 400 error whenever a request sets any of the three sampling parameters, `temperature`, `top_p`, or `top_k`, so all three have to be removed from the request.

A fourth setting triggers the same status code: the thinking type `"disabled"`. If the brainstormer should answer with no up-front thinking, Claude Sonnet 5.5 accepts `thinking: {type: "between_tools"}`, its lowest thinking setting, at `high` effort or below.